Recruiters at a staffing agency in Montréal want their plugin to be called "Révision de CV". The developer assumes that accents are the obstacle and strips them, yet the upload still returns `400`.

The capitals and spaces are the problem. An upload to the Claude Enterprise Plugins API must include exactly one manifest, located at `.claude-plugin/plugin.json`, and it must declare a `name`. That `name` allows up to 64 characters of lowercase letters from any alphabet, digits, and hyphens. Uppercase letters, spaces, underscores, and other punctuation are rejected. The friendlier label goes in `displayName`, at most 64 characters, and `description` is capped at 500:

```json
{
  "name": "révision-de-cv",
  "displayName": "Révision de CV",
  "description": "Reviews candidate résumés against a job posting."
}
```

These rules hold for creating a plugin and for creating a version.